Referrals convert several times better than cold approaches, and business owners regularly hold more referral routes than they realize. Both claims come from the scoring guide for lead-finder, a skill in Anthropic's Small Business plugin. To uncover these routes, which the guide calls warm paths, lead-finder directs Claude to compare each target company with three things: the customers the owner already has, associations the two share, and geography where they overlap.